**Copying one config block onto both web tools in Claude Managed Agents seems simplest. Do `web_search` and `web_fetch` take the same options?**

Only partly. In Claude Managed Agents (beta header `managed-agents-2026-04-01`), each tool is an entry in the agent toolset's `configs`. Both entries accept `enabled`, `permission_policy`, and the two domain settings: `allowed_domains`, the only hosts the tool can reach, and `blocked_domains`, hosts it cannot reach. An entry sets at most one of those two lists.

The other two settings each belong to one tool. `max_content_tokens` applies to `web_fetch` only, and `user_location` applies to `web_search` only. In Python:

```python
"configs": [
    {
        "name": "web_search",
        "blocked_domains": ["ads.example.com"],
        "user_location": {"type": "approximate", "country": "US", "timezone": "America/Los_Angeles"},
    },
    {
        "name": "web_fetch",
        "allowed_domains": ["arxiv.org"],
        "max_content_tokens": 50_000,
    },
]
```